Windsor.ai Ads and Marketing Data, a plugin in the Claude marketplace, covers more than its main ad and social sources such as Instagram, Google Ads and TikTok. According to its listing, it also reaches LinkedIn, Shopify, Google Merchant Center, Amazon, Threads, Microsoft Ads, GoHighLevel, HubSpot, Salesforce and Stripe, plus the rest of Windsor.ai's 350+ sources. Users analyze that data in Claude, Cowork and Claude Code.